**Giving an unreadable model ID a friendly name in Claude Desktop on 3P**

Some model IDs, including Amazon Bedrock application inference profile ARNs and gateway routing aliases, can't be converted into a readable name by the picker in Claude Desktop on third-party (3P). An administrator can supply the text that users see while Claude Desktop keeps sending the ID in `name` to the provider. The field for this in an `inferenceModels` object entry is `labelOverride`, shown with a placeholder ARN:

```json
{
  "inferenceModels": [
    { "name": "<inference-profile-arn>", "labelOverride": "Engineering model" }
  ]
}
```